# Removing a Claude Tag Bundle from a Slack channel or workspace

When a Claude Tag Bundle should no longer be attached to a particular Slack channel, or to a Slack workspace, an organization can undo the attachment through the Claude API. One operation covers both cases, channel and workspace alike. That operation is called Detach Bundle, and it belongs to the beta organization endpoints for Claude Tag, with the path `/v1/organizations/claude_tag/bundles/{bundle_id}/targets/{target_id}`.